**The `REPO:` and `PR NUMBER:` prompt format in Claude Code Action**

`REPO:` and `PR NUMBER:` are the two labeled lines that the Claude Code Action migration guide (v0.x to v1.0) calls the standard format for giving context in the v1.0 `prompt` input. Each label is followed by a GitHub context variable, an expression that holds a value from the workflow run:

```yaml
prompt: |
  REPO: ${{ github.repository }}
  PR NUMBER: ${{ github.event.pull_request.number }}
```

The guide notes that GitHub context variables are accessible in the prompt, and it recommends this format for consistency.